Claude Fable 5 is stronger than Claude Opus 4.8 both at office-style deliverables and at loosely defined requests. For enterprise workflows, it follows instructions, keeps within scope, and turns out professional-grade financial analysis, spreadsheets, slides, and documents. For ambiguity, it performs well when a request is complex and multithreaded (made of several intertwined strands) and the model is asked to work out the next steps.